A trivia-game studio uses Claude Opus 4.8 to draft questions for a "year in review" pack. The developer wants to know how recent an event can be before writers must paste background material into the prompt themselves.

Two dates are published for Claude Opus 4.8, and both are January 2026: the training data cutoff and the reliable knowledge cutoff. The reliable knowledge cutoff is the date through which a model's knowledge is most extensive and reliable.

January 2026 is therefore the studio's dividing line, and it falls months before the model's release on May 28, 2026. A pack about 2025 lies inside the cutoff. For events from spring 2026, the writers should supply the facts in the prompt. If later built-in knowledge matters more, Claude Opus 5.6, the current Opus model, has a reliable knowledge cutoff of October 2026.